The SuperBooks connector, which gives Claude access to a user's SuperBooks bookkeeping account, allows Claude to draft a new invoice. Drafting and sending are separate steps: according to the SuperBooks listing in the Claude marketplace, the drafted invoice is "never sent until you say so", so it stays a draft until the user tells Claude to send it.